A developer who wants to keep their existing IDE and development tools unchanged can do so with Claude Code, which runs in the terminal and works beside them. To gain more capabilities, Claude Code draws on what the developer already has: it can call command line tools such as Git, and it can use MCP servers such as the one for GitHub.